**Incident write-up (illustrative): an OAuth credential archived with no replacement**

*Setting.* An agent on Claude Managed Agents (beta, header `managed-agents-2026-04-01`) ran maintenance code in a `limited` cloud sandbox with a key from the session's organization, before December 14, 2026.

*Sequence.*
- The code tried to validate an `mcp_oauth` vault credential, received 400, and misread this as a broken credential.
- It archived the credential, and the call succeeded.
- It created a new `mcp_oauth` credential with a `refresh` block and received 403.
- It tried to record the failure as a memory through the Claude API and received 403.
- The agent then wrote a note to a file under `/mnt/memory/`, which worked.

*Analysis.* The three errors were exactly the three kinds that apply before December 14, 2026, with any organization's key: validation (400, or 400 or 403 for another organization), `mcp_oauth` writes with `refresh` (403), and memory changes (403). Memory changes cover creating, updating or deleting memory stores or memories, archiving a store and redacting a memory version.

The damage came from the call that succeeded. The session's organization's key may read, archive or delete vaults and credentials, but afterward the credential, or each credential in the vault, can't be used again, and creating the replacement can fail with any key.

The note went through because the memory restrictions apply only to Claude API calls. Mounted stores stay readable and writable as each store's access mode allows.

*Action.* Both the archive call and the create call now run from CI. A developer's machine or a server would also serve.